cash-flow-snapshot, a skill in Anthropic's Small Business plugin, builds its forecast in three windows: 0–30 days, 31–60 days and 61–90 days. For each window, expected inflows are the accounts receivable (AR) due in it, adjusted for mean payment lag, the average days from invoice or transaction date to receipt. Expected outflows are accounts payable (AP) due in the window plus the fixed costs that fall in it. Net cash position is inflows minus outflows.